**Q: When the date works out, is the answer just "yes"?**

A bare yes is not what the quote-build skill in the Claude for Manufacturing plugin asks for. If the requested delivery date can be met, the skill tells Claude to say so and also to state what the date depends on. It names two usual dependencies: the material arriving, and the current shop load holding. A passing result therefore reaches the estimator with its conditions attached, along the lines of a date that is achievable provided the stock comes in and the committed work on those work centres stays as it is.